A public library approved a reading-recommendation service weeks ago, and now the developer finds an access token and a connection ID in storage but nothing to renew the token with. He fears he must disconnect the library and start over.

In Linked billing (Claude Platform OAuth, in beta), the code exchange at linking returns the customer's OAuth tokens and connection ID. A connection is the record tying the library's Claude organization to one of the developer's user profiles. A refresh token, however, has two conditions: **Offline access** is on for the app, and the customer approved `billing:attribution offline_access`.

If the library's approval lacked `offline_access`, unlinking is unnecessary. With **Offline access** on, the library approves again, this time with `billing:attribution offline_access`. The new approval replaces the existing connection and yields a refresh token.